Four different buttons in a ski resort operator's plugin admin panel started failing together: upload a new plugin, upload a new version, switch the live version, and download files. The list page still loaded.

That pattern points to the organization's customer-managed encryption key. In the Plugins API for Claude Enterprise, these requests return `400` with `cmek_key_disabled` or `cmek_key_network_blocked` while the key is unavailable:

```
POST /v1/organizations/plugins
POST /v1/organizations/plugins/{plugin_id}/versions
POST /v1/organizations/plugins/{plugin_id}
GET  /v1/organizations/plugins/{plugin_id}/versions/{version}/content
```

In order, they are the plugin create, the version create, the change of served version (the version members receive), and the archive download. Any of them can also return `503`.

The panel should read `error_code` instead of showing a generic "bad request." On either code it can tell the administrator that the key is unavailable. Restoring the key clears the errors.